Handing over an astronomy club's observing-night planner, a freelancer writes one sentence about data handling for the next volunteer. The planner's agent runs for a long while, then pings a server. Her draft says, "Neither program applies, no exceptions."

The first half is correct. The planner uses Claude Managed Agents and its webhooks (beta, header `managed-agents-2026-04-01`), and both listed programs, zero data retention (ZDR) and HIPAA, show the same status. The second half overstates things, because one program has an exception:

| Program | Status | Exception |
| --- | --- | --- |
| ZDR | Not eligible | Self-hosted Managed Agents under Legacy ZDR |
| HIPAA | Not eligible | None; the status applies to all Managed Agents sub-features |

A corrected handover note lists both statuses, attaches the self-hosted Legacy ZDR exception to ZDR alone, and adds that session transcripts persist until someone deletes them.